A hobbyist game developer, Lena, notices that her Claude Ultra plan comes with an allowance for calling Claude from her own code each month. She has barely touched it while redrawing her sprites, and she wonders whether she can ask for the unused amount as money or let it pile up for a launch in autumn.

Neither works. That allowance is the monthly API credits included with Claude Max, Ultra, and Team plans. These credits come with the plan and aren't purchased, which is why they can't be refunded. They also expire at the end of each billing cycle, so an unused amount from one cycle isn't there for autumn. If Lena wants value from this month's API credits, she should schedule her experiments, such as generating test dialogue, before the current billing cycle closes.